A backend developer at a tutoring company has added a check to her "Connect Zoom" login, comparing the random value Zoom sends back with the one she saved earlier. A reviewer points out that the saved value stays in the user's session after the check passes.

The OAuth skill in the Zoom plugin, a partner-built plugin in Anthropic's knowledge-work-plugins GitHub repository, lists this as a common mistake: reusing the `state` parameter. `state` is the random value that guards an OAuth flow against Cross-Site Request Forgery (CSRF). If it remains in the session after verification, it can be reused. The fix is to delete it as soon as it matches, so each value works once:

```javascript
// ✅ CORRECT: Delete state after verification
if (state === req.session.oauthState) {
  delete req.session.oauthState; // One-time use
}
```